# Worked Example: A Guide for a Removal-Defense Clinic

Suppose a supervising attorney at a law school clinic uses the legal-clinic plugin from Anthropic's claude-for-legal repository and wants a guide specific to removal defense. The tool for this is build-guide, the skill that helps a supervisor author or revise a per-practice-area guide configuring how the student-facing skills behave. It accepts an optional practice area such as "immigration" or "housing," but she runs it without one:

```
/legal-clinic:build-guide
```

**Naming the clinic.** The skill asks which clinic the guide is for and lists Immigration, Housing, Family, Transactional, Criminal defense, Consumer and Other. She picks Other, so it asks for a short name. That name is made lowercase and hyphenated to form the filename, here `immigration-removal-defense.md`.

**A profile mismatch.** Her clinic's CLAUDE.md does not include this area among the practice areas under `## Clinic profile`. The skill will write the guide anyway, but it warns her that student-facing skills won't route intakes to the area until the profile lists it. She can fix that later with:

```
/legal-clinic:cold-start-interview --redo
```

**Setting a reading level.** One item on the skill's checklist is the reading level for client communications. The skill notes that 6th grade is the usual target for legal aid, and she adopts it.

**Seeing the result.** After the remaining topics are covered and the file is written, the skill offers a test run of `/legal-clinic:draft` under the pedagogy posture she chose, which is the setting for how much the skill does versus the student. Accepting lets her view the output as one of her students would.